The `infrastructure/test/` directory is where the Canopy build plan, in Anthropic's archived `riv2025-long-horizon-coding-agent-demo` repository, puts its mandatory tests for the AWS Cloud Development Kit (CDK) stack. A snapshot test checks that `cdk synth` output matches a known-good template. Assertion tests verify the DynamoDB key schema and global secondary indexes, the Lambda runtime, memory and timeout, the API Gateway CORS configuration, and least-privilege IAM roles. The first command below runs the tests, and the second validates synthesis:

```bash
cd infrastructure && npm test
```

```bash
cd infrastructure && npx cdk synth
```